# Support reply: doubled spans and a missing `user.id` (Anthropic Python SDK)

**Ticket.** "We trace the Anthropic Python SDK with OpenTelemetry. Every request shows up twice, and our Claude API spans have no `user.id`."

**Reply.** Take the duplicates first. For one request, the SDK's span and the Claude API's span share a name, so two entries can be normal. Compare the span kind or `service.name` to see which is which. If a second library also traces the SDK, switch off that library's tracing or the SDK's.

Headers can overlap too. When your HTTP client instrumentation already sends trace headers, this client stops the SDK from sending its own trace context and baggage headers while it continues to emit spans:

```python
client = Anthropic(open_telemetry={"propagation": False})
```

Every SDK except C# has this option.

For `user.id`, the ID travels as baggage, meaning key-value pairs in the W3C `baggage` header. With the SDK's propagation on, attach it around the call and detach it afterwards:

```python
from anthropic import Anthropic
from opentelemetry import baggage, context

client = Anthropic()

token = context.attach(baggage.set_baggage("user.id", "4f2a"))
try:
    message = client.messages.create(
        model="claude-opus-5-6",
        max_tokens=1024,
        messages=[{"role": "user", "content": "Hello, Claude"}],
    )
finally:
    context.detach(token)
```

If the attribute is still absent, go through these checks:

1. The W3C baggage propagator must be registered with OpenTelemetry. C# is the only SDK that doesn't need this step.
2. TypeScript services must also register a context manager.
3. The ID must not contain an email address, because the API drops such values to protect user privacy.
4. The API doesn't set `user.id` when the organization has a HIPAA or FERPA data-handling restriction with Anthropic.